Projects in Claude Cowork keep folders, instructions, and memory together for recurring work. Cowork is the feature in which a user describes an outcome and Claude works through the steps. In the legacy setup, where **Chat** and **Cowork** are separate options, Claude Desktop shows a **Project or folder** picker below the message box. On claude.ai the picker reads **Project** and lists the user's projects.